**Questions and answers: changing and deleting Zoom Rooms content**

The answers below report what the granular OAuth scopes reference in the Zoom plugin for Claude (anthropics/knowledge-work-plugins) lists under Zoom Rooms Content. A granular scope is the permission string paired with a given Zoom API endpoint.

*Which scope deletes a Digital Signage library playlist?*
The reference lists `zoom_rooms:write:digital_signage_library_playlists:admin`, or the same scope ending in `:master`. It is also the scope for adding a playlist, updating a playlist, updating its content items and updating its published rooms.

*Does deleting a Digital Signage content item use that playlist scope?*
No. It is listed with `zoom_rooms:write:digital_signage_library_contents:admin` or its `:master` form. Four other content endpoints share that scope: adding a digital signage URL, adding an image or video, updating an image or video file and updating a content item's attributes.

*Is there a folder scope for signage content folders?*
None is listed. Adding, updating and deleting a digital signage content folder all use `zoom_rooms:write:digital_signage_library_contents:admin` (or `:master`), and getting a folder uses `zoom_rooms:read:digital_signage_library_contents:admin` (or `:master`).

*Is deleting background image library content also listed under a write scope?*
No. For the Zoom Rooms background image library, `zoom_rooms:write:background_library_content:admin` is listed for adding content. Updating content is listed with `zoom_rooms:update:background_library_content:admin`, and deleting it with `zoom_rooms:delete:background_library_content:admin`.

*What would a cleanup job touch if it removed a playlist, a signage item, a signage folder and a piece of background content?*
Three scopes, because the signage item and the signage folder share one:

```
zoom_rooms:write:digital_signage_library_playlists:admin
zoom_rooms:write:digital_signage_library_contents:admin
zoom_rooms:delete:background_library_content:admin
```